Blake Umlauf, GTM (go-to-market) Engineer at OpusClip, said in Anthropic's case study that "Claude Code made more sense for us than buying more software." For a small team, he explained, it allows moving quickly and building lightweight tools, with workflows that fit the way the team works. He also pointed to how it handled existing code: "It actually read my existing scripts before writing new ones."